The customer issuer and your server's issuer are the two issuer URLs involved in accepting workload authorization grants, the short-lived JWTs that identify agents in Claude Managed Agents (beta, by request). The customer issuer is an Anthropic URL that identifies a customer, meaning the organization that runs the agents. Your server's issuer is the URL that identifies your own OAuth authorization server.